**When a Claude API user profile is restricted, where do I read why, and when it ends?**

Retrieve the profile with `GET /v1/user_profiles/{id}` and look at its `enforcement_actions` list. Each entry is one open action with these fields:

- `type`: `restriction` or `ban`
- `id`: the action's ID
- `reason`
- `opened_at`: when the action opened
- `expires_at`: a time, or `null`

Only open actions are listed. After a `user_profile.enforcement_action_resolved` event, the resolved action is gone from the list. That event belongs to organization webhooks (beta), and its delivery isn't live.

The field is missing altogether if your `anthropic-beta` header has `user-profiles-2026-09-04` or an earlier user profiles beta.